**Describing a prompt and its arguments in Python MCP code**

A prompt on a Python Model Context Protocol (MCP) server carries descriptions at two levels: one for the prompt as a whole and one for each argument it accepts. The overall description goes in `@mcp.prompt`, next to the name. Each argument is described in the function signature with `Field(description=...)`. A prompt that rewrites a document in Markdown, named `format` and built by `format_document`, uses both.

```python
@mcp.prompt(
    name="format",
    description="Rewrites the contents of the document in Markdown format."
)
def format_document(
    doc_id: str = Field(description="Id of the document to format")
) -> list[base.Message]:
    # Return a list of messages
```